A PHP real-estate listing site crashes right after a deploy, on the line that sets up its connection to Claude. The developer searches the outbound traffic logs for a failed call and finds none. The line is:

```php
$client = new Anthropic\Aws\Client();
```

This is the SDK client for Claude Platform on AWS, Anthropic-operated access to Claude through AWS. It requires an AWS region and a workspace ID, with no default for either. When one is missing, the client throws at construction time and sends no request, which accounts for the empty logs.

The place to look is local configuration. The new deploy must define `AWS_REGION` and `ANTHROPIC_AWS_WORKSPACE_ID`, or the code can pass both values directly:

```php
$client = new Anthropic\Aws\Client(awsRegion: '...', workspaceId: '...');
```

The `ant` CLI behaves differently. A missing workspace ID doesn't throw there, so confirm the setup with `ant auth status`.